**Q: Weird one: empty, read-only files I never made are showing up in my project while Claude Code works. Is Claude creating junk?**

They are placeholders from Bash sandboxing. On Linux and WSL2, while a sandboxed command runs, 0-byte read-only files can appear at denied paths where no file existed yet, such as a protected path.

A placeholder can also stay behind. One case is moving the session to the background while a sandboxed background command is still running. Leftovers matter because, until you delete one, creating a file or folder with the same name can fail, even in a later session. If placeholders remain after the command ends, run `claude doctor` in the folder where the session started, then remove them.